**Update Bundle, Update Bundle Plugins, and Update Bundle Repositories: shared rules**

Update Bundle, Update Bundle Plugins, and Update Bundle Repositories are three Claude Tag endpoints in Anthropic's beta Organization API that modify a Bundle, the object that holds Plugins, repository access, credentials, and domains.

```
POST /v1/organizations/claude_tag/bundles/{bundle_id}
POST /v1/organizations/claude_tag/bundles/{bundle_id}/plugins
POST /v1/organizations/claude_tag/bundles/{bundle_id}/repositories
```

All three follow the same two rules. When two updates are made, the later one wins. Some Bundles are managed in claude.ai, and an update of such a Bundle returns 400.